**Q: We downgraded a repo to read-only for a Claude Code agent proxy profile. The event lists its ID in two places. Is that a duplicate?**

It is expected. In the Compliance API's `ccr_agent_proxy_profile_updated` activity (`GET /v1/compliance/activities`), `read_only_repo_ids_added` inside a `github_access_changes` entry lists the numeric GitHub repository IDs that became read-only, meaning the profile can now read them but not write to them. A repository the profile could write to before also appears in `repo_ids_removed`, unless the access mode was the legacy "all".

```json
{
  "repo_ids_removed": [123456],
  "read_only_repo_ids_added": [123456]
}
```

At most 100 IDs are included in `read_only_repo_ids_added`, and `read_only_repo_ids_truncated` indicates when more changed.